Using Claude Code with Google Cloud's Agent Platform calls for four settings: authentication, project, region, and model pins. An interactive wizard collects them, and newcomers to the platform can launch it from the login screen. From a session, the command is `/setup-vertex`. It won't show up in the `/` menu while `CLAUDE_CODE_USE_VERTEX=1` is unset, which means you need to enter the complete command yourself.